Planning notes for a dairy cooperative's milk-collection assistant include the line "connect Claude to our route-planning tool server next sprint." The developer has blocked out an afternoon for it and assumes the work can begin whenever the calendar says so.

The plan relies on MCP tunnels on Claude Platform, which carry requests from Anthropic through a proxy you run to an upstream MCP server. An earlier step belongs on the schedule, because the feature is in research preview and you have to request access before trying it. The request form is at https://claude.com/form/mcp-tunnels, and the developer should submit it ahead of any setup work. This applies to tunnels on Claude Platform; MCP tunnels in Claude Enterprise are covered by their own documentation.